**The Design plugin in Claude Cowork**

Design decisions tend to be spread across Slack threads, meeting notes and screenshots that people pasted into a channel. Claude Academy's use case "Design spec from scattered threads" shows how Claude Cowork gathers that material into a single design spec that is ready for review. The Design plugin is offered there as a starting point.

The plugin bundles ready-made skills, which are listed by slash name. It is meant to speed up design work from early exploration through to pixel-perfect specs, and it covers six areas:

- critique
- design system management
- UX writing
- accessibility audits
- research synthesis
- dev handoff

Two of its skills match two of those areas directly. `/design-handoff` takes a design and generates developer handoff specs from it. `/research-synthesis` takes user research and distills it into themes, insights and recommendations. A designer who has finished a flow and must brief engineers would choose the first, while someone holding raw research findings would choose the second. The plugin ships with other research and structuring skills as well, and they already follow the section order that most design reviews expect.

Installing the plugin is not a requirement for assembling a spec. In some organizations an admin manages plugins, and the Design plugin may not be available yet. In that case the installation step is skipped, and an ordinary prompt asking Claude to assemble the material into one spec still works.